# How to send a short-lived token header from Claude Code to a Claude apps gateway

Claude apps gateway is a self-hosted service between Claude Code clients and a model provider. If a proxy in front of it demands a short-lived token in an extra header, use the `customHeadersHelper` settings key. It names a script that prints the header, and Claude Code runs the script again to refresh the token. Developer machines need Claude Code v2.1.341 or later.

**1. Install the script.** Each developer machine gets an executable that prints the header as JSON. Replace `get-workspace-token` with the command that issues your token. This one is saved as `/usr/local/bin/gateway-headers.sh`:

```bash
#!/bin/sh
token=$(get-workspace-token) || exit 1
printf '{"X-Workspace-Token": "%s"}\n' "$token"
```

**2. Reference it in managed settings.** For the header to go out at sign-in, the key belongs in every managed settings file, macOS profile, or registry policy that sets the gateway URL. In `managed-settings.json`:

```json
{
  "forceLoginMethod": "gateway",
  "forceLoginGatewayUrl": "https://claude-gateway.internal.example.com",
  "parentSettingsBehavior": "merge",
  "customHeadersHelper": "/usr/local/bin/gateway-headers.sh"
}
```

**3. Exempt six paths at the proxy.** Browser sign-in and telemetry keep working only if the proxy accepts these requests with no header:

- Browser sign-in: `/device`, `/device/deny`, `/oauth/callback`
- Telemetry exports: `/v1/metrics`, `/v1/logs`, `/v1/traces`

**4. Test it.** Run `/login` on a developer machine and send a prompt. When the proxy rejects a request, review the exempt paths and check whether the script failed.